Sensitivity label blocking, the Claude setting meant to keep Claude from reading files and email with chosen Microsoft Purview labels, is in Anthropic's words "a best-effort filter that depends on the labels Microsoft reports." Coverage is incomplete, since not all files or surfaces are included. For that reason Anthropic says the setting shouldn't replace an organization's own access controls.